**One user message per browser result, or one for all?**

*After Claude calls three browser actions, I append three separate user messages, and for the assistant side I store only the text. Is that how the history should look?*

Anthropic's hand-written loop for the beta browser toolset (Python and TypeScript SDKs) differs on both counts. The assistant message holds the whole of `response.content`, `tool_use` blocks included. The turn's results then travel together in a single `user` message whose `content` is the list of `tool_result` blocks:

```python
messages.append({"role": "assistant", "content": response.content})
# ...answer every call, collecting into results...
messages.append({"role": "user", "content": results})
```

That `results` list mixes both kinds of answer: results from calls the driver executed, and error results for calls skipped after an earlier failure in the turn.